An IT support technician is asked by a coworker whether letting an AI click around in a browser could go wrong. He wants a straight answer about the main danger. Anthropic says that Claude in Chrome carries the same risks as any AI agent acting in a browser, and names prompt injection as the chief one. In a prompt injection attack, a malicious actor hides instructions inside web content, which could be a web page, an email, or a document. The person using the browser may not be able to see those instructions at all. They can still redirect Claude into taking actions that the user never intended, which is why the technician's coworker should know about this risk before handing Claude a task.